`handoff-work` is a skill in the XMemo plugin for Claude, which gives Claude a user-owned memory shared with other AI tools. The skill prepares or receives an XMemo handoff, either between Claude sessions or between compatible AI agents such as Claude, Codex, GitHub Copilot, or Kiro. Its listed uses include switching agents and transferring unfinished work.